# Handover Notes: Taking Over a Service That Uses Agent Skills

You are inheriting a service that sends Claude Messages API requests with Agent Skills, which are folders of instructions, scripts, and resources that run through the code execution tool. Here is how to get your bearings in the first week.

**Day one: see what exists.** Call the List Skills endpoint. Its response covers Anthropic's pre-built Skills as well as custom Skills, the ones uploaded to our workspace. Add the `source` parameter to narrow the list to one origin.

**Day two: learn the two management references.** Creating, reading, updating, and deleting Skills belongs to the Skill management API. Anything about versions belongs to the Skill versions API.

**Day three: read a version's content.** `GET /v1/skills/{skill_id}/versions/{version}/content` downloads a skill version. This step is unavailable on Microsoft Foundry, which does not support that endpoint and which provides Skills only on Hosted on Anthropic deployments.

**Day four: audit the model settings.** The service's configuration files name Haiku, Sonnet, and Opus models. Compare each against the IDs supported for Skills through the API:

| Family | Supported model IDs |
| --- | --- |
| Haiku | `claude-haiku-4-5-20251001`, `claude-haiku-5-5` |
| Sonnet | `claude-sonnet-4-6`, `claude-sonnet-5`, `claude-sonnet-5-5`, `claude-sonnet-5-6` |
| Opus | `claude-opus-4-5-20251101`, `claude-opus-4-6`, `claude-opus-4-7`, `claude-opus-4-8`, `claude-opus-5`, `claude-opus-5-5`, `claude-opus-5-6` |

Flag any configured ID from these three families that is absent from the table.

**Day five: write it down.** Record each Skill the service calls, whether Anthropic or our team manages it, the model that runs it, and the platform it is deployed on.